The head of content at a travel-guide publisher left a comment an hour ago: she is unsure whether Claude's walking-tour descriptions should lose points for skipping opening hours. While she is in a meeting, the developer considers running five cases anyway, since the cost is trivial.

The developer should wait. In an eval of a Claude app, where inputs are run through the app and graded against a rubric (the written scoring criteria), no paid call should begin while a design question remains open, and a small pilot run is no exception. Sliding quietly from "let's refine the rubric" to "I ran it" costs trust faster than it costs tokens. The developer proposes an answer to the opening-hours question, lets her settle it, and asks for an explicit OK before making the first paid call.